**Q: When Claude searches the web and summarizes the results for me, isn't clicking through to the links redundant? It already read them.**

Clicking through is still worthwhile. When Claude works with web search results, you should review the sources it cites, because what you get from Claude is a synthesis. The original websites may contain important context or details that the synthesis leaves out. Suppose you ask Claude to research a topic and it returns a short overview with citations: the cited pages may hold details that never made it into that overview. Reading them also helps you spot information that could be misinterpreted without its full context.